**Q: Cookbook sub-agent recipe: what does the last call to Opus look like?**

In Step 6 of "Using Haiku as a sub-agent" (Claude Cookbook, published March 13, 2024), the synthesis step is one call to the Claude API made with the Anthropic Python SDK:

```python
from anthropic import Anthropic

client = Anthropic()
response = client.messages.create(model="claude-opus-5-5", max_tokens=4096, messages=messages)
```

The model ID `claude-opus-5-5` selects Claude Opus 5.5, and `max_tokens` is set to 4096. The `messages` list carries the user's question plus the information that the Claude Haiku 5.5 sub-agents extracted from the PDFs earlier. Note that this call names the Opus model directly. It does not reuse the recipe's `MODEL_NAME` variable, which holds `"claude-haiku-5-5"`.